Anthropic checks your key when you click **Verify** (on Claude Enterprise the button is **Add**) while setting up customer-managed encryption keys (CMEK). One identifier has to be present for the key to pass, stored as a tag, a label, or a key policy condition according to your key management service. That identifier is the Anthropic organization ID. On Claude Platform on AWS the key policy works differently and names the AWS account instead.